`chmod +x` is the step that makes a Claude Code subagent's hook validation script executable on macOS and Linux. Run it once the script file exists, using the same path that the hook's `command` field names. For the `db-reader` example subagent, whose `PreToolUse` hook checks Bash commands for SQL write keywords, the command is:

```bash
chmod +x ./scripts/validate-readonly-query.sh
```